Management asked for a lower bill on a chemistry synthesis-planning assistant, and the engineer has awkward results. In her Claude API cost search, the strongest tier in the grid missed the pre-registered quality floor at every effort level. A colleague suggests trying smaller tiers next.

The result already answers the question. A staircase walk over model tiers and effort levels starts on the top row partly because that row doubles as a regime test. When the whole top row fails the floor, the eval sits at or above the models' capability frontier. Lower tiers are presumed to fail as well, since the walk assumes that quality rises with tier at fixed effort.

Upgrading this assistant is therefore a quality matter and not a cost matter. She should stop searching for savings and tell management so plainly.